# How to evaluate a community MCP server in Claude for Manufacturing

The custom-connector skill in Anthropic's Claude for Manufacturing plugin ranks the ways of reaching a plant's systems on a seven-tier access ladder. Tier 2 is an MCP (Model Context Protocol) server published by a community or a third party. These are the steps the skill lays down for that tier.

**1. Run the search.** The rule for Claude is "Search for it; do not tell the customer to." It is to query the public MCP registries and the vendor's community with the session's tools, then report each hit marked as community and unverified. When the session has no search tool, Claude is to report the rung as not checked, give that reason, and continue down the ladder in the same turn.

**2. Write the evaluation.** Adopting a server is quicker than building one, but the server will see production data, so the review must be a real one. Seven checks need an answer, and *not found* is the answer wherever the listing is silent:

- Publisher, maintainer and last change, since a stale server is a fork you will own.
- Licence and dependencies, since a free MCP that needs a paid commercial driver (a JDBC licence, a vendor SDK) is not free.
- Transport, since a local `stdio` server, unlike a remote one, reaches the session only while its machine is on.
- Location and host (the customer's machine, their server or the publisher's cloud), which decides who sees the data.
- Read-only enforcement.
- Requested scope and data destinations.
- Ownership of the security review.

**3. Apply the two gates.** Reject any server that sends data somewhere other than the system it connects to. Get a named role at the customer to own the security review before wiring begins.